An imported workspace, or a skill created by an earlier build of the Anthropic Terraform provider, is guarded against destruction and replacement even if nobody asked for that in the configuration. Service accounts and federation rules behave the same way. The reason is that `anthropic_workspace`, `anthropic_skill`, `anthropic_service_account`, and `anthropic_federation_rule` are among the resources that carry `deletion_protection`, and its value is `true` unless you set it otherwise.